The Claude Desktop app can read documents directly from a folder on the user's computer. For due diligence, this is an optional alternative to uploading each file individually: when the 10-K, 10-Q, proxy, clinical trial protocol and patent filings are already stored locally, Claude Desktop can take them from the folder. Cross-document analysis still depends on the filing set being complete, since a missing filing goes unannounced.